**`rm -rf` on `/mnt` or the working directory in Claude Code**

Deleting `/mnt` itself, or the very directory you are working in, gets a prompt from Claude Code in Manual mode even when an allow rule covers `rm`. Approving the prompt lets the removal go ahead. These two targets count as critical paths, meaning locations whose removal Claude Code checks specially. Their status holds after you switch off the mounted drive prompt for recursive removals on mounted drives, so starting a session with `CLAUDE_CODE_DISABLE_MOUNTED_DRIVE_RM_PROMPT` set to `1` does not let `rm -rf` on them run unprompted.